`/v1/agents`, `/v1/sessions` and `/v1/environments` are the applicable endpoints for the data handling status of Claude Managed Agents (beta), the product that includes cron-driven scheduled deployments. That status has two parts. The endpoints are not eligible for HIPAA, which is the case across all Managed Agents sub-features. They are also not eligible for zero data retention (ZDR), except for self-hosted Managed Agents under Legacy ZDR.